**`MessageCreateParamsContainerUnion` keeps `OfContainers`**

`MessageCreateParamsContainerUnion` is a union type in the Claude Go SDK whose field `OfContainers` keeps its name in the latest version. The rename of `OfContainers` to `OfContainer` applies to the beta unions alone. Code on the latest Go SDK can therefore contain both spellings correctly: `OfContainer` on a beta union and `OfContainers` on `MessageCreateParamsContainerUnion`. Older v2 versions, part of the release line for Claude API version `2026-10-21`, still have the `s` in the beta unions too.